**Q: Is there a Claude plugin for getting the Bitmovin player into a web app? What does it cover?**

Yes. The Bitmovin plugin, listed in the Claude plugin marketplace on claude.com, teaches Claude how to integrate the Bitmovin Web Player SDK. Its listing names both v8 and Player Web X. The topics covered are installation, DRM (digital rights management), ads, analytics and subtitles, along with patterns for React, Next.js and Vue. The plugin also covers common pitfalls. Alongside the player material, it bundles skills for other Bitmovin work, including live encoding, VOD (video on demand) encoding and Bitmovin Observability, the analytics side of the platform.